Grace runs IT for a small architecture studio. People join and leave projects often, and she wants a script that shows who has access to a shared Zoom calendar, adds newcomers and removes those who have moved on.

The Zoom Calendar API handles this with ACL (access control list) rules. The Calendar reference in the Zoom plugin for Claude, from the anthropics/knowledge-work-plugins repository, lists five operations on two paths. The first path covers a calendar's rules as a set, and the second addresses one rule by its `aclId`:

```
GET    /calendars/{calId}/acl            Listacl
POST   /calendars/{calId}/acl            Insertacl
GET    /calendars/{calId}/acl/{aclId}    Getacl
PATCH  /calendars/{calId}/acl/{aclId}    Patchacl
DELETE /calendars/{calId}/acl/{aclId}    Deleteacl
```

Grace's script lists the calendar's rules with `Listacl` and creates a new rule with `Insertacl`. It reads a single rule with `Getacl`, updates it with `Patchacl` and deletes it with `Deleteacl`.